**Keeping editor selections out of Claude Code messages in VS Code**

Highlighted text in the VS Code editor can be added to the messages you send to Claude Code. A developer who leaves a few lines selected while asking about something unrelated may prefer that the selection stay out. Claude Code 2.1.300 (October 14, 2026) introduced a setting for stopping that addition, and its name is `claudeCode.attachSelection`.